A plugin with a single skill and nothing else is the simplest of the three templates offered by the create-cowork-plugin skill, part of the cowork-plugin-management plugin in Anthropic's knowledge-work-plugins GitHub repository. It needs just three files in the example: the manifest `.claude-plugin/plugin.json`, the skill file `skills/meeting-notes/SKILL.md` and a `README.md`. No agents, hooks or `.mcp.json` file appear in it. This minimal template in `example-plugins.md` is the sample plugin called `meeting-notes`.